A list version, identified by an ID beginning with `elst_`, is one complete CSV file of Anthropic's zero data retention (ZDR) eligibility list. The file opens with a header row and has two columns, `legal_name` and `domains`. Where a company has several domains, semicolons separate them, and some companies have no domain at all. The list changes over time, so a company building on Claude Platform checks unmatched customers ("end customers") again whenever a new version is published.